**Q: Web fetch gave me `url_not_allowed`, but I never set up a blocklist in my request. Who blocked it?**

Your request is only one place a block can come from. On the Claude API, the web fetch tool returns `url_not_allowed` for two groups of reasons.

The first is domain filtering rules. These include `allowed_domains` and `blocked_domains`, and also your organization's settings, so check those even when your tool definition has no filter.

The second is restrictions on Anthropic's side. Examples are private addresses, `robots.txt`, and URLs that seem to carry a credential you didn't supply.

This code differs from two neighbors. `url_not_accessible` means the fetch failed with an HTTP error. `url_not_in_prior_context` means the URL never appeared earlier in the conversation in a source that counts.